**I ran `claude mcp login` for my claude.ai connector and approved it in the browser. Is that everything, or is there another step in Claude Code?**

It depends on whether the session already existed. Any Claude Code session you start after authorizing connects to the connector with nothing more to do. A session that was already running, such as one you've been driving over Remote Control, needs a reconnect. Run `/mcp reconnect` with the connector's name, unquoted:

```text
/mcp reconnect claude.ai Slack
```

You can type it at the Claude Code prompt. It also works from the Claude mobile app or the web, provided the session runs in an interactive terminal.